Trail of Bits describes two kinds of tool work in its entry in Anthropic's Powered by Claude directory of businesses that use Claude. First, the company says it develops custom tools targeting specific vulnerabilities. Second, it says it improves traditional security tools, and it names fuzzing, rules-based analysis, and secure software configurations as examples.